A Claude Platform organization purchased through the AWS or Azure marketplace has no way to join a company's parent organization. An admin who wants a brand-new child organization under the parent can't create it alone and has to ask the account team. A company that enrolls keeps the same invoicing it had before. These are the limits that apply while Claude centralized management, offered on Enterprise plans, is in beta.